**We've wired up MCP subscriptions, so I was going to rip out our periodic `tools/list` refresh. Safe?**

Keep it. Model Context Protocol (MCP) notifications are best effort: nothing guarantees that every notification will be sent or received. Transport reconnects are a particular weak point. If a `notifications/tools/list_changed` message is lost and your client depends on it alone, the client can go on working from an outdated tool list.

For that reason MCP clients should also rely on polling to preserve the freshness of their results. What the `subscriptions/listen` stream of version 2026-07-28 does give you is efficiency: since the client is notified when updates occur, it can poll less often. Reduce the frequency of the refresh if you like, but leave it in place.